Diego Chahuán, co-founder of Vambe, said of choosing Claude: "The main difference was function calling reliability." Function calling is how Vambe's AI agents execute real business actions rather than only replying to messages. In Chahuán's words, when a model misunderstands a function call or executes it incorrectly, "it doesn't just break the conversation—it costs the customer money or damages their reputation." He said Claude got this right far more consistently than other models. The Vambe case study identifies Sonnet 3.5 as the model with which these calls began working reliably.